An account executive has just added the Moda design plugin to Claude and is looking at an empty message box, unsure how to phrase a first request. Moda's listing in the Claude marketplace suggests three prompts to try. The first is "Turn this sales call into a follow-up deck," which suits the call she finished an hour ago. The second, "Make three Meta ad concepts in our brand," asks for advertising ideas in the company's look. The third, "Create a one-page PDF from this brief," turns a written brief into a single-page document. Each is one plain sentence that names the format wanted. She starts with the first, since the prospect is expecting a follow-up.